Monthly API credits are how Anthropic powers the demos given by its local community leaders. These leaders show live demos, build prototypes of their ideas and pass their knowledge on to the people in their community, which Anthropic frames as staying sharp and teaching from experience. The credits are a benefit of the Claude Community Ambassadors program.